A contracts manager at a furniture importer works in the Claude desktop app all day and wants legal review tools there without touching a terminal. Claude for Legal, the set of legal plugins in the GitHub repository anthropics/claude-for-legal, installs into Claude Cowork through the interface. She opens the **Cowork** tab, clicks **Customize** in the left sidebar, clicks **Browse plugins**, and installs the plugins she wants. If a colleague has handed her an edited copy, she can upload it as a custom plugin file, which is any plugin directory zipped up.

Once a plugin is installed, its skills fire automatically when they are relevant. She can also type `/` to reach its slash commands. Any scheduled agents that come with the plugin run on the cadence set in their frontmatter.